Planning how many workspaces a Claude Platform organization can hold starts from the default cap of 1,000. An organization with 1,000 active workspaces that it created is at the cap, while one with 990 active and 200 archived is below it, because archived workspaces don't count. The default workspace doesn't count either. Your account team is the contact for more capacity. At the cap, a create request fails with status `400` and the message `Workspace limit reached`.